Streaming under client-side fallback, the beta Claude SDK middleware for retrying refusals, needs no special handling of the switch: the fallback model's events are added to the stream that is already open. The final message names the serving model. Some refusals aren't retried in a stream, so check the stop reason anyway. In Python:

```python
from anthropic import Anthropic, BetaFallbackState, BetaRefusalFallbackMiddleware

client = Anthropic(
    middleware=[BetaRefusalFallbackMiddleware([{"model": "claude-opus-4-8"}])],
)
state = BetaFallbackState()

with (
    state,
    client.beta.messages.stream(
        model="claude-opus-5-5",
        max_tokens=1024,
        messages=[{"role": "user", "content": "How do I prevent buffer overflows in C?"}],
    ) as stream,
):
    for text in stream.text_stream:
        print(text, end="", flush=True)
    response = stream.get_final_message()
print("\nServed by", response.model)
```